Picture a support team whose list of ticket intents has grown from eight to twenty-five. Every added class calls for more examples, so the one prompt that Claude uses to classify tickets keeps expanding and may become unwieldy. At 20 or more intent categories, the team can consider splitting the work among several classifiers arranged in levels. That design is a hierarchical classification system built from a mixture of classifiers, also described as a taxonomic hierarchy.